**policy-monitor: the policy diff in direct query mode**

The `policy-monitor` skill belongs to the AI Governance plugin (`ai-governance-legal`) in the anthropics/claude-for-legal repository. In direct query mode, the user describes a proposed AI practice and the skill checks it against the current AI policy and the use case registry on six points: use case category, scope of AI use, automated decisions, disclosure to affected parties, vendor data use, and human oversight. The comparison is laid out as a table that sets the current policy or registry position beside the proposed practice. Its verdict column takes the values 🟢 Covered, 🟡 Gap or 🔴 Conflict.